A restriction or ban on a Claude API user profile can end when Anthropic resolves it, when its `expires_at` time passes, or when the profile is deleted. Only the first two count as triggers for `user_profile.enforcement_action_resolved`; deletion produces no such event. The start of an action, when Anthropic opens it, maps to `user_profile.enforcement_action_opened`. These are event types in the organization webhooks beta whose delivery isn't live, so Anthropic sends neither.